When `stop_reason` is `"schema_enforcement_failed"`, two copies of a message thread's history can disagree. The Claude API might not store that response, while the SDK's thread helper can keep it. The value means the output never matched its schema, and on a stream the failure can arrive as an `error` event. Message threads (beta, header `message-threads-2026-08-12`) are server-held Messages API conversations. In your own loop with a schema or strict tools, exclude the response from your history and open a new thread without it right away. Don't send a continue request to see whether a 404 comes back.